**Questions and answers: Claude Code agreements for an Enterprise organization**

**Which terms of service govern an Enterprise organization's use of Claude Code?**
The Commercial Terms of Service, which also cover Team and Claude API users. The Consumer Terms of Service are for Free, Pro, Max, and Ultra users.

**If we have executed a Business Associate Agreement (BAA) with Anthropic, does it reach Claude Code?**
It does in two setups. One is the HIPAA configuration, and the other is Claude Code with Zero Data Retention (ZDR) enabled for the relevant organization. What is available differs by organization, and ZDR in particular isn't available for all of them.

**What kind of session does the HIPAA configuration describe?**
It describes local sessions used with a Claude for Enterprise account. The two places for those sessions are the Claude Code CLI and the Code tab in Claude Desktop.

**What must the organization have set up?**
HIPAA has to be enabled. In addition, the organization needs either the unified HIPAA configuration applied or the earlier configuration for Claude Code (local mode) and Cowork (local mode).

**We have the earlier configuration. Are cloud sessions covered?**
Not yet. For Claude Code cloud sessions and for Remote Control, the BAA applies only after the unified HIPAA configuration is in place and an Owner has turned the feature on.

**We applied the unified configuration, but no Owner has turned on Remote Control. Is it covered?**
No. Both conditions are required, so coverage of Remote Control waits until an Owner has it turned on.